Halfway through submitting his invoicing server to Claude's Connectors Directory, Kwame sees the developer portal flag several of his tools. The tools run fine in his own tests: one lists invoices, another deletes drafts. He gave each of them a name and a description and nothing more.

The flags point to missing tool annotations. For a connector (a remote MCP server) to be listed in the directory, each of its tools needs a `title` together with whichever of `readOnlyHint` or `destructiveHint` applies. The portal marks any tool that lacks them.

Kwame's fix is to go through every tool, not just a sample. The invoice-listing tool gets a `title` and `readOnlyHint`, and the draft-deleting tool gets a `title` and `destructiveHint`. Reviewers also read tool names and descriptions, so he should check those against the connector review criteria at the same time.